**Q: Testing Continue with Claude on our connector: the form posts, then the browser just sits on our page. No redirect. Ideas?**

Check your Content Security Policy. If it has a `form-action` directive, that directive can block the redirect that follows the form post during connector sign-up, which is part of the Sign in with Claude beta.

Add two entries to `form-action`. The first is `https://auth.claude.com`. The second is the origin of Claude's `redirect_uri`. Both belong in the directive, so confirm that neither is missing before you run the connection again.